The values `2026-10-21` and `experimental-claude-tag-2026-10-21` appear in the documented example request for deleting a Claude Tag Bundle Domain through the beta Claude API:

```
anthropic-version: 2026-10-21
anthropic-beta: experimental-claude-tag-2026-10-21
```

The plain date is carried by the string header `anthropic-version`. The experimental value is carried by `anthropic-beta`, a header typed as an array of `AnthropicBeta` values. Delete Bundle Domain lists each of these headers as optional.